**New to LLM work: people keep saying "latency." What is it for Claude, what drives it, and can I do anything about it?**

Latency is how long the model takes to process your prompt and generate an output. Several factors influence it, including the size of the model, how complex the prompt is, and the underlying infrastructure that supports the model and the point of interaction.

You can act on it in three ways with the Claude API:

1. Pick a faster model, such as Claude Haiku 5.5.
2. Trim the tokens in your prompt and in the expected output, while keeping performance high.
3. Stream responses, so output starts arriving before generation is finished and the application feels more responsive.

Apply these after you have a prompt that already works well.